Every month, Rosalind has to tell the board of a regional hiking charity how its website is doing in Bing search. They ask how often the site showed up, how many people clicked, where it ranked, and which search terms are worth writing about next.

The plugin Bing Webmaster Tools by Markifact, listed in the Claude marketplace, addresses the reporting side of her job. Its listing states that Markifact's Bing Webmaster Tools MCP reports on five things: Bing clicks, impressions, positions, crawl stats and keyword research. Clicks, impressions and positions answer the board's first three questions, and keyword research speaks to the fourth. Crawl stats are also available if she wants to include them. Because the plugin works inside Claude, Rosalind can gather these figures there.